An operations manager at a company with several business units keeps a hand-edited spreadsheet of which teams have their own Claude Console setup and who first ran each one. It goes stale whenever someone spins up a new one.

The Claude API's compliance activity feed records these events. When an owner of the organization creates a Claude Console organization under the same parent organization, the feed logs a `platform_organization_created` activity.

```
GET /v1/compliance/activities?activity_types[]=platform_organization_created
```

Two fields fill her columns. `admin_email` holds the email address of the new organization's initial administrator. `parent_organization_id` names the parent that both the creating organization and the new one belong to, with a value such as "parent_org_01HX...". She should keep paging until `has_more` is `false`.